The setup steps for Claude Code server-managed settings, which Claude for Teams and Claude for Enterprise customers use to deliver configuration from Anthropic's servers, are not the right instructions for every organization. The exception depends on where the provider or gateway was set. If it was set at claude.ai under Organization settings > Desktop 3P, the instructions to follow are those in the Enterprise Admin Console guide.